**Claude stopped halfway through a report: which token applies?**

A long report is half written when the response ends in a `refusal` stop. If that Claude API request had the Resumable Messages beta enabled (`resumption-2026-10-08`), the turn may not be lost, because a second model can sometimes take it over. The token to use in that case is the resumption token. It stands in for the fallback credit token, and the credit it carries is the same. Where the general guidance on refusals and fallback conflicts with the Resumable Messages rules, the latter apply, both at refusal stops and for requests using server-side fallback.